**A draft is ready, but there's no way to send it to another app**

After Claude writes a text or email on an Android phone, the user expects to pass it to an app such as the default messenger, WhatsApp, Slack or the email app. When no such choices show up, one thing to confirm is that the phone has messaging and email apps that are installed and have been set up. The other suggested step is to clear Claude's cache from the device settings. Both fixes address missing sharing options in Claude for Android.